**Exercise: predict what these Anthropic Python SDK spans record**

Read the code, answer the questions, then compare. `provider` is an OpenTelemetry tracer provider, the object that creates spans, built earlier in the program.

```python
client = Anthropic(
    open_telemetry={"tracer_provider": provider, "traces": {"content_mode": "content"}}
)

message = client.with_options(
    open_telemetry={**client.open_telemetry, "conversation_id": "conv_42"}
).messages.create(
    model="claude-opus-5-6",
    max_tokens=1024,
    messages=[{"role": "user", "content": "Hello, Claude"}],
)
```

1. Where do the spans go, and do they hold the prompt?
2. The shell has `ANTHROPIC_OPEN_TELEMETRY_PROPAGATION=false`. Does it apply?
3. Why is `**client.open_telemetry` there?
4. Where does `conv_42` show up?

**Answers**

1. They go to `provider`, and `content` mode puts prompt and response text in them.
2. It does not. Supplying `open_telemetry` overrides every `ANTHROPIC_OPEN_TELEMETRY*` variable, and keys left out of the dictionary take their defaults. Propagation therefore stays on.
3. `with_options()` hands back a copy of the client and swaps out the entire `open_telemetry` option. Unpacking the current value carries the provider and content mode into the copy. Passing only `{"conversation_id": "conv_42"}` would discard both settings.
4. The SDK writes it to `gen_ai.conversation.id`, which links calls that share the ID into one conversation. No ID is set unless you provide one. Since the ID is exported in `metadata_only` mode as well as `content` mode, it must be free of personal data and secrets.